# Worked example: reading an agent-to-agent exchange in Claude Managed Agents

Suppose the primary agent in a Managed Agents session hands a task to a callable agent named `researcher`, which later answers. The beta List Events endpoint of the Claude API (`GET /v1/sessions/{session_id}/events`) has two event types for such messages. The samples below use placeholder IDs and leave out `id`, `content` and `processed_at`.

The primary agent sends the task. An observability event is emitted to the sender's output stream:

```json
{
  "type": "agent.thread_message_sent",
  "to_session_thread_id": "sthr_RESEARCHER",
  "to_agent_name": "researcher"
}
```

When the message arrives, a delivery event is written to the target thread's input stream:

```json
{
  "type": "agent.thread_message_received",
  "from_session_thread_id": "sthr_PRIMARY"
}
```

`from_agent_name` is missing here because the message came from the primary agent. That optional field names the sender only when the sender is a callable agent. `from_session_thread_id` is always there and gives the public `sthr_` ID of the sending thread.

For the reply, the pattern flips. The `agent.thread_message_sent` event gives the primary thread's `sthr_` ID in `to_session_thread_id` and has no `to_agent_name`, since that field is absent when the recipient is the primary agent. The `agent.thread_message_received` event has `from_agent_name` set to `researcher`.

Both event types carry the message in a `content` array, which can hold text, image, document or redacted blocks. A redacted block is a placeholder for content withheld by Anthropic model policy.

An `agent.thread_context_compacted` event may also turn up in the same session. It is not a message between agents. It signals that context compaction (summarization) occurred, and apart from `type` it has just `id` and `processed_at`.